**Looking up one credential in a vault through the Claude API**

When an application knows which vault holds a credential and has that credential's ID, it can read the record back with a GET request to `/v1/vaults/{vault_id}/credentials/{credential_id}`. The reply describes that one credential and leaves out its sensitive fields. In the Claude API, this beta operation is named Retrieve a Credential.